**Leftover login routes after moving to a real identity provider**

Lucía modeled her language school's Claude connector on Anthropic's example Express server, where course listings are public and student records need an account. Her prototype handled logins with placeholder routes. The school's identity provider is now ready, and she wonders whether those routes should stay as a fallback.

The example demonstrates lazy authentication, in which Claude asks for OAuth sign-in only once a protected MCP tool is called. To be self-contained, it acts as its own authorization server, with stub `/authorize` and `/token` handlers.

Lucía should set `authorization_servers` in her protected resource metadata, the document telling Claude who issues tokens for the MCP endpoint, to the real issuer, and then delete those stubs. Claude finds the real `/authorize` and `/token` endpoints by fetching that issuer's RFC 8414 metadata.